Scattered through a pharmacology flashcard app are copies of the same check: if a response has `stop_reason: "refusal"`, meaning Claude declined the request, send it again to another model. The Python developer would like to delete those copies.

The Anthropic SDK includes a refusal-fallback middleware for this job. Middleware is code that the SDK runs around each request. This one takes a declined request and automatically sends it again to a fallback model.

Three conditions apply. First, it is opt-in: having the SDK installed is not enough, and nothing is resent until the developer registers the middleware. Second, it acts on requests sent through `client.beta.messages`, so the flashcard calls need to use that path. Third, a streaming request can still deliver the refusal to the app with no resend, even when a fallback model remains, so streaming code should keep handling `stop_reason: "refusal"`.